An entry named `<name>@inline`, a heading opening with `Session-only plugins`, or a JSON `scope` value of `session` all identify a Claude Code plugin that was loaded for one session through `--plugin-dir` or `--plugin-url` rather than installed. Such a plugin is absent from the listing unless that flag is repeated ahead of the subcommand. For a plugin in `./my-plugin`, the working form of `claude plugin list` is `claude --plugin-dir ./my-plugin plugin list`.